Developer Console Workspaces included controls over spending, rate, and access when Anthropic added them on September 10, 2024. A developer working with the Claude API could use them to set custom spend limits or custom rate limits. Access was controlled with user roles. These controls came alongside two other Workspace abilities, API key grouping and per-project usage tracking.